Last use, not first use, is the moment from which the cache period of up to 24 hours runs. If a schema is sent to Claude on Monday morning and used again that evening, the evening request is the one to count from. What gets cached is only the JSON schema; no other part of the request is. This rule belongs to the qualified zero data retention (ZDR) terms for structured outputs, the Claude Platform feature that shapes a response to a supplied schema. Those terms also place restrictions on Covered Models.